**Worked example: an MCP tunnel on a Kubernetes cluster with a non-private Service CIDR**

A team runs an MCP tunnel for Claude Platform (research preview) on managed Kubernetes. The tunnel's proxy, which relays requests to the team's upstream MCP server, logs `IP validation failed: <ip> is not a private address`, with the Service's address in place of `<ip>`. The message says that the upstream hostname resolved outside the RFC1918 private ranges.

The server is inside the cluster, so the team suspects the cluster's addressing. Certain managed distributions allocate the Service CIDR, the block that Service addresses come from, outside RFC1918. One command tests the idea:

```bash
kubectl get svc kubernetes -n default -o jsonpath='{.spec.clusterIP}'
```

The returned address isn't in any private range, which confirms the suspicion. The team looks up the cluster's Service CIDR and, since the address is legitimate, adds that block to `upstream.allowed_ips` in `config/mcp-proxy.yaml`. The setting is a YAML list with one CIDR per item:

```yaml
upstream:
  allowed_ips:
    - 10.0.0.0/8
    - 172.16.0.0/12
    - 192.168.0.0/16
    - <your-service-cidr>   # placeholder for the cluster's Service CIDR
```

The private ranges stay in the list because `allowed_ips` replaces the default, and the team's other upstreams use those ranges.

An engineer asks whether the egress range in the tunnel network requirements belongs here too. That range concerns a different hop, from the cloudflared connector out to the tunnel edge. The list above governs the connection from proxy to upstream, where IPv4 is the only supported protocol.